**Identifying a 400 from Get Connector Request**

When a Claude Enterprise organization fetches the member requests for one directory connector through the Claude API's beta Connectors API and receives HTTP 400, the response body can identify the error. The field to read is `error.details.error_code`. Besides the general HTTP errors that any method may produce, Get Connector Request has one listed code for that field, paired with status 400: `too_many_connector_requests`.